**Our team is on a regular Claude plan and I heard there's an API for controlling which websites Claude Tag can hit. Can we use it, and is it stable yet?**

Only if your organization is a Claude Enterprise organization. The Claude Tag API, which is what you would use to manage the domain entries on a Claude Tag Bundle (the rules that allow or block Claude's network requests to named hosts), is limited to Claude Enterprise.

It is also still a beta. The beta header for it is `experimental-claude-tag-2026-10-21`, and in the Python SDK the domain methods sit under the beta namespace, at `client.beta.organization.claude_tag.bundles.domains`.